Two complaints reached the developer of a PHP hiking-route describer on the same day: Claude's text now lands in one lump where it used to trickle in, and longer descriptions fail with a timeout. Both began after a custom Guzzle client was added to the streaming call.

One omission explains both. In the Claude API PHP SDK, the client passed as `'streamingTransporter'` in the `requestOptions:` of `createStream()` must be created with `'stream' => true`. Without it, nothing arrives until the whole response has, and the timeout limits the entire stream.

```php
use GuzzleHttp\Client as GuzzleClient;

// Delivers everything at the end; 5 seconds cover the whole stream
new GuzzleClient(['timeout' => 5.0]);

// Streams; 5 seconds cover only the wait for the start
new GuzzleClient(['timeout' => 5.0, 'stream' => true]);
```

With the second form in place, route descriptions stream again.